**First day on a team that uses Claude Models on Google Cloud (Anthropic managed). The repo's Python script just calls `AnthropicGoogleCloud()` with no secret in it. What do I run so it works on my machine?**

Sign in with the Google Cloud CLI:

```bash
gcloud auth application-default login
```

That sets up Application Default Credentials, the mechanism from which the platform's SDK clients get a Google access token. The client (in beta) picks the token up itself, which is why the script holds no secret:

```python
from anthropic import AnthropicGoogleCloud

client = AnthropicGoogleCloud()
```

Signing in proves who you are, but permission is separate. The identity you sign in with needs `roles/claude.user` on the project, so ask whoever manages IAM to grant it. The client also needs the project and workspace ID, for example from `ANTHROPIC_GOOGLE_CLOUD_PROJECT` and `ANTHROPIC_GOOGLE_CLOUD_WORKSPACE_ID`.